A museum volunteer has written a short description of a new exhibit and wants an audio version for visitors who would rather listen than read. He has no recording setup and does not want to use his own voice.

Narration through the Speko plugin in Claude follows three steps. He pastes the script, picks one of the 100+ voices that Speko's listing offers, and gets the audio file back. For a first try, the listing suggests typing "Narrate this paragraph in a calm voice." A longer version of the same prompt, also from the listing, makes the output explicit: "Narrate this paragraph in a calm voice and send me the audio file." He pastes the exhibit text with that request once Speko is connected.